**We're on Amazon Bedrock, not the bedrock-runtime variant, and I had planned around Claude Opus 5.6 with preserved thinking. Is that combination available?**

Claude Opus 5.6 isn't in the set for that platform. Preserved thinking, the feature that determines whether a model can use thinking blocks returned from earlier turns, is available on Amazon Bedrock in the Messages API for four models: Claude Fable 5.1, Claude Opus 5.5, Claude Sonnet 5.5, and Claude Haiku 5.5.

If you stay on Amazon Bedrock and want an Opus model with the feature, Claude Opus 5.5 is the one. Amazon Bedrock (bedrock-runtime) counts as a separate platform, and its Messages API has preserved thinking for nine models, among them Claude Opus 5.6.